Batch actions in `computer_toolset_20260801` (several computer use calls in one response) typically end with `screenshot`, so that Claude, on supporting models such as Claude Opus 5.6, can observe the outcome before determining its next move. When a batch ends differently, the application can add the screenshot to the last result itself:

```json
{
  "type": "tool_result",
  "tool_use_id": "toolu_01Ppr3sZ3TnE9m6VUu4RyH2K",
  "toolset_name": "computer",
  "content": [
    { "type": "text", "text": "OK" },
    {
      "type": "image",
      "source": { "type": "base64", "media_type": "image/png", "data": "iVBORw0KGgo..." }
    }
  ]
}
```

Claude then always receives the current screen, and a round trip is saved.